**Which models can resume a long turn on Claude Platform on AWS? We'd like to use a Mythos model if possible.**

No Claude Mythos model is listed for Resumable Messages on Claude Platform on AWS, so you'd need another family there. Resumable Messages let one assistant turn pause and carry on in a later request with a resumption token. On Claude Platform on AWS, the feature is in beta on the Messages API for these models:

* **Fable:** Claude Fable 5.2, Claude Fable 5.1, Claude Fable 5
* **Opus:** Claude Opus 5.6, Claude Opus 5.5, Claude Opus 5, Claude Opus 4.8
* **Sonnet:** Claude Sonnet 5.6, Claude Sonnet 5.5, Claude Sonnet 5
* **Haiku:** Claude Haiku 5.5